Before writing a driver that lets Claude click through a website or control a desktop, settle which API the agent will call. If the plan is Managed Agents, the Python and TypeScript SDK classes for this work are unavailable there. Switching platforms does not change the choice of API, because Amazon Bedrock, Microsoft Foundry and every other supporting platform list only the Messages API, in beta, for the browser and computer use SDK toolsets.